A `wait` call from the Claude Messages API wait tool (`wait_20261101`) hands timing to the client, because the API does not wait. The client sends its next request when a result is ready, or when any `timeout_seconds` in the call's input or the client's own `max_wait_seconds` has passed. In that request, the `wait` call receives a `tool_result` of its own. Each ready result is sent as a `tool_result` with the `tool_use_id` of the call it belongs to. `max_wait_seconds` is set on the tool definition, and the API does not enforce it.

```json
{
  "type": "wait_20261101",
  "name": "wait",
  "max_wait_seconds": 300
}
```